A plant superintendent wants yesterday's production figures waiting when the first shift arrives, with nobody at a keyboard. He also worries about nights when the data file fails to arrive.

Chain 3 of Anthropic's Claude for Manufacturing plugin, the morning plant pulse, is built to run unattended. It asks nothing, and it is idempotent, meaning it is safe to repeat. If last night's export did not land, it still runs and says so at the top.

The part he must supply is the trigger, because a plugin cannot wake itself up. He creates a scheduled task in Cowork, or uses Claude Code's own scheduling, and points it at this request:

```
run the morning production report for yesterday
```

The plugin keeps the details in `shared/scheduling.md`.